**Q: My `CanUseTool` callback reads `mcpServer` fine, but the same property is always missing in my `PreToolUse` hook. Is that a bug in the TypeScript Agent SDK?**

No, the property has a different spelling there. The object is `McpServerProvenance`, which names the MCP server behind an `mcp__*` tool and the origin of its definition. The `CanUseTool` options carry it in camelCase as `mcpServer`, while hook inputs carry it in snake_case as `mcp_server`. Five hook inputs include it: `PreToolUse`, `PostToolUse`, `PostToolUseFailure`, `PermissionRequest` and `PermissionDenied`.

Even with the right spelling, expect it to be absent sometimes. Both the hook inputs and the `CanUseTool` options omit it for tools that don't come from an MCP server, so check that it exists before reading from it. These fields require Agent SDK v0.3.274 or later.